**Renewing an expired Zoom access token for a user**

An app acting for a Zoom user gets a fresh access token, once the old one has expired, by presenting its refresh token to Zoom's token endpoint, `https://zoom.us/oauth/token`. The call is a POST with form-encoded content (`application/x-www-form-urlencoded`) and an `Authorization: Basic` header carrying the client ID and secret as base64-encoded `CLIENT_ID:CLIENT_SECRET`. Its body reads:

```
grant_type=refresh_token&refresh_token=REFRESH_TOKEN
```

The Zoom plugin in Anthropic's knowledge-work-plugins repository lists this as the refresh request of User OAuth, the Authorization Code flow.